Auto is one of the settings in which Claude, using the Microsoft 365 connector, can send mail and change files without asking the user first. It is an example rather than the only such setting. Anyone who prefers to approve each change personally should follow the guidance titled "Approve changes in Microsoft 365" and set up approval before starting to use the connector, not after Claude has begun to act.